# Troubleshooting: telemetry is off, but Anthropic still keeps records of Claude Desktop activity

**Applies to:** Claude Desktop deployments managed with the Enterprise Admin Console.

**Symptom.** An administrator turned off both kinds of telemetry on the **Telemetry & updates** page and expected that to end all record keeping by Anthropic.

**Cause.** Telemetry is two specific streams from Claude Desktop: essential telemetry, meaning crash and error reports, and non-essential telemetry, meaning product analytics. Anthropic stores them unless they are turned off, and prompts and responses appear in neither. In Claude Desktop 20.3155.0 or later, an organization with certain data terms, such as zero data retention, also has no crash or error reports sent. Several other records are separate from telemetry.

**Service logs.** Anthropic logs the console, Claude sign-in, and the requests that users' apps send to Anthropic. An entry can include organization and account IDs, IP address, user agent, the time, and the API route called with its result. Anthropic also keeps analytics of the console and Claude sign-in, such as the pages a person views and the actions they take. The telemetry switches change neither of these.

**Sign-in records.** Browser sessions, sign-in attempts, and the tokens that Anthropic issues to users' apps are stored. For each session secret and each token, Anthropic keeps a hash in place of the value. A record can carry the person's email address, IP address, user agent, location down to the city, sign-in method, and the time.

**Site safety check logs.** Requests from Claude in Chrome and the built-in browser are logged with the user's account ID, IP address, request timestamp, and OS/Chrome version. When the checked site is on Anthropic's site safety list, a separate record includes its host name, without an account ID, organization ID, or IP address.